The buttons at the bottom of a Claude inline visual (a diagram or interactive view built inside a chat answer) send follow-up prompts. Clicking one causes a second visual to stream in underneath, built around that narrower question. The first visual remains in place, and the user scrolls between the two. An orbit visual, for instance, had buttons for angular momentum, escape velocity and changing orbits.